**State handles on authenticated MCP servers**

A state handle such as `basket_id` ends up in the user's chat log, and SEP-2567 (created 2026-03-11) warns that an ID that can be pasted anywhere could become an unauthenticated capability. For an authenticated Model Context Protocol (MCP) server, the ID should be only a name, and the server should check `(id, auth_context)` on every call. The proposal compares this to Google Doc IDs, which sit in URLs and browser history while an ACL, not ID secrecy, controls access.